Third-party plugin and skill names can show up in Claude Code's OpenTelemetry output when no tool-detail choice has been made, and an explicit `0` hides them. Going the other way, `1` adds raw tool error strings, tool input arguments, user-authored workflow names, and MCP server names to traces and logs. Neither value strips MCP server and tool names from span attributes like `tool_name`. From project or local settings, only off values take effect. The variable is `OTEL_LOG_TOOL_DETAILS`.

```json
{
  "env": {
    "OTEL_LOG_TOOL_DETAILS": "0"
  }
}
```